An operations developer at a wholesaler has two chores to automate. One is copying stock counts into an old desktop inventory program. The other is checking delivery slots on a supplier's website. Both are handled today by recorded click scripts that someone keeps repairing.

Claude Platform has a separate tool for each kind of chore. The computer use tool controls desktop computer environments with the Messages API, so it matches the inventory program, which lives on a desktop. The browser use tool lets Claude navigate, read, and interact with webpages, so it matches the supplier's site.

One detail affects planning for the second job: with the browser use tool, the browser is one that the developer runs. The wholesaler's team supplies that browser, and Claude works with the pages in it. The deciding question for each chore is whether it happens across a desktop environment or within webpages.